The `customize` skill in the law-student plugin, from Anthropic's claude-for-legal repository, lists the phrases that should trigger it: "change my [thing]", "add a class", "update my profile", "new semester" and "customize". Once running, it can adjust the student's current classes, learning style, outline preferences, bar prep subjects, seed materials (the student's own study documents, such as prior outlines and old exams) or study session cadence.